**Keeping an unattended Claude Code session working**

A Claude Code session with nobody watching can end up waiting on a permission prompt. To have such calls denied so the work continues, without leaving the current permission mode, there is a settings key rather than a mode switch. Choosing `dontAsk` would mean adopting a separate permission mode. The key that works with the mode already in use is `permissions.denyInsteadOfPrompting`, set to `true` in managed or user settings.